**Registrants operations in the Zoom Events API**

The Registrants tag of the Zoom Events API holds two operations, and both use GET. They appear in `skills/rest-api/references/events.md`, the endpoint inventory in the partner-built Zoom plugin for Claude in the anthropics/knowledge-work-plugins repository. `getRegistrants` lists the registrants of an event, and `getSessionAttendeeList` lists the attendees of one session. Both paths are relative to the base URL `https://api.zoom.us/v2`.

```
GET /zoom_events/events/{eventId}/registrants
GET /zoom_events/events/{eventId}/sessions/{sessionId}/attendees
```